**We call Claude from both Python workers and a Ruby web app. What do I pin each to for API version 2026-10-21?** I'm writing the upgrade ticket and want both numbers right.

The number is the same for both. Python needs version 2.0.0 of the `anthropic` package, and Ruby needs version 2.0.0 of the `anthropic` gem. Each is the first version of its SDK to use Claude API version `2026-10-21`. An Anthropic SDK uses the API version that was current when its major version was released, so upgrading the package or gem is how you switch.

Add one check to the ticket: calls on Amazon Bedrock to a model numbered 4.6 or lower must stay on their current SDK version, since Bedrock supports `2026-10-21` only for Claude 4.7 and later.